Running training for a 200-person marketing agency leaves little spare time. The person in that job wants to know how skilled colleagues are with AI, gather evidence without much effort, and end up with a plan for helping them improve.

The listed topics of Anthropic's webinar "Measuring AI Fluency at Your Organization," scheduled for October 13, 2026, followed that sequence. The first was what AI Fluency is and why usage numbers alone do not capture it. A simple measurement framework of mindsets, access, and task success came next. The third topic was lightweight ways for an organization to start collecting these measurements in its own environment, which matches Anthropic's promise to show how to collect them "without a huge lift." The last was how to turn the findings into an enablement plan, so the agenda ran from definition through measurement to a plan.